A targeted compliance review needs a way to narrow down which chats to look at. Anthropic's Compliance API serves this purpose with a filterable listing of chat metadata. Earlier times appear before later ones, because sorting is time ascending on the `order_by` key, and id settles the order of any tied entries. The operation that provides this listing is named List chats:

```http
GET /v1/compliance/apps/chats
```